**Q: New to the Claude Compliance API. How do I get the actual conversation from a cloud Cowork session?**

It takes two calls. For Claude Enterprise organizations, the Compliance API exposes remote sessions, such as cloud Cowork sessions and Claude Tag sessions started in Slack, through a pair of endpoints:

```
GET /v1/compliance/apps/sessions/remote
GET /v1/compliance/apps/sessions/remote/{session_id}/messages
```

The first lists session metadata: fields like `id`, owner, `status` and `created_at`. The second returns the transcript of one session, meaning its user prompts, assistant responses, and tool calls and results. List first, take an `id` from the response (for example `cse_01WpQrStUvXyZaBcDeFgHjK6`), and use it as `{session_id}` in the messages request.